Not having a massive collection of categorized tickets is an obstacle for traditional machine learning, which requires labeled data at that scale. It need not block automated ticket classification, though. A few dozen labeled examples are enough for Claude's pre-trained model to classify customer support tickets effectively, and working from so few examples significantly cuts data preparation time and costs.